**Q: Two things on Claude Commerce Agents: what should my idempotency key be, and how does the agent learn that the customer finished something on another page?**

For a write that your platform deduplicates, the backend guide in Anthropic's anthropics/commerce-agents repository says to derive the idempotency key from the session id and a hash of the cart lines.

Steps completed outside the conversation are reported through app events. When the customer finishes something like a payment page or a verification code, your host queues an app event on the session, and the next turn reads it. Both points belong to the guide's advice on keeping multi-step flows in order, where the backend holds the flow's state keyed by session.